**Claude Cowork's monday.com plugin can change things on my boards too, right? Not just look at them? And how does it connect?**

Correct: the monday.com plugin for Claude Cowork has full read and write access to monday.com. Reading lets it report on what is already there, such as what is overdue on a board. Writing lets it make changes, such as adding a task or moving one to In Progress. The connection is made through OAuth, an authorization standard. The plugin's marketplace listing puts it as "Full read and write access via OAuth" and describes the natural-language use of the plugin as "secured with OAuth."